`on-work.sh` is the script that runs once per work item in the NVIDIA OpenShell sandbox quickstart for Claude Managed Agents. If it exits non-zero, nothing retries that work item, and the session stays stuck. Recovery has two parts: fix the problem the script logged, then create a new session. One failure has a recognizable signature. An exit about 15 seconds after the `(creating)` line, carrying `ControlSupervisorStartFailed`, points to rootless Docker.